# How to Answer a Request for a Non-Existent Resource in an MCP Server

A Model Context Protocol (MCP) server offers resources that clients identify by URI. These steps follow SEP-2164, a Final MCP proposal created on 2026-01-28, for the case where the URI a client sent matches nothing on the server.

1. **Reply with an error, not with empty content.** Servers MUST NOT return an empty `contents` array for a resource that does not exist. A client that receives one cannot know whether the resource is real but holds no content, or is absent altogether.
2. **Set the code to `-32602`.** This is the JSON-RPC code called Invalid Params, and the proposal makes it a MUST for a missing resource.
3. **Put the missing URI in `data`.** The error's `data` field SHOULD include the `uri` that could not be found. This step is a SHOULD, whereas the first two are MUST-level rules.

For a request with `id` 2 that asked for `file:///nonexistent.txt`, the response takes this shape:

```json
{
  "jsonrpc": "2.0",
  "id": 2,
  "error": {
    "code": -32602,
    "message": "Resource not found",
    "data": {
      "uri": "file:///nonexistent.txt"
    }
  }
}
```

The `code` identifies the failure, the `message` describes it in words, and `data.uri` names the resource that was requested.

SEP-2164 records the design as accepted and does not reflect later protocol changes, so confirm these steps against the current MCP specification and its changelog, which are authoritative.